`anthropic_federation_rule` lets the Terraform configuration that creates a workspace also produce the means of signing in to it. With Anthropic's provider (beta), a second configuration then uses that federation rule as its credential to manage Managed Agents resources in the workspace. The rule isn't enough alone. It has a service account, and the first configuration must add that account to the new workspace with an `anthropic_workspace_service_account` resource. These are organization resources, so the first configuration needs a credential with `org:admin`; an Admin API key doesn't cover service account or federation types.